Content, documents and folders are the subjects of four tool names found in a Claude marketplace plugin: `searchContent` refers to content, `listDocuments` and `listDocumentQueries` refer to documents, and `getFolder` refers to a folder. These four tools ship with the Omni Analytics plugin for Claude, whose listing says users can explore the content their team already built.